A bakery chain's marketing assistant, Chloe, has told Claude that flyers should "look like our brand." Words only go so far, because the flyers need the real logo, the real fonts and the current price list.

A Claude skill, a playbook that teaches Claude a workflow, can include reference materials and assets for cases where instructions alone aren't enough. These can be brand assets (font files, logos, color palettes, design templates), reference documents (policy guides, workflow procedures, database schemas), templates, data files (CSV lookup tables, JSON configurations, pricing databases), and media files such as images or audio samples. Chloe uploads her files while creating the skill through conversation. She does not have to sort them herself: Claude determines whether to embed guidance in the `SKILL.md` instructions, the file that explains the process, or bundle it as a reference file.